Projects in Claude are available to all users, and that includes people with free Claude accounts. The free plan does set a cap: a free user can create a maximum of five projects. Once a project is set up, the user can start chats with Claude inside it, and anything uploaded to the project's knowledge base is used across all of those chats.